**Q: I'm about to connect our issue tracker to a channel for Claude Tag. Who will be able to get tickets changed once I do?**

Anyone in the channel can use that team connection, at whatever level of access Claude's account in the tracker is set to. The account's access decides the outcome for every person who asks.

If Claude's account can make changes in the issue tracker, any channel member can ask Claude to update a ticket. If the account can only read, Claude can look tickets up but cannot change them, no matter who is asking. The admin sets up Claude's account in the tool, and whatever Claude does there appears under that account.